An employee hands Claude a task in unified Claude, the combined chat and Cowork experience for Claude Enterprise, and reports that Claude can't reach a website. The setting to look at starts out switched off for Enterprise organizations, so an untouched configuration has it disabled. The helpdesk finds it by opening Organization settings, going to Capabilities > Code execution, and locating Allow network egress.